The chatbot project in the Claude Academy course "Claude with Google Cloud's Vertex AI" is a CLI-based application, meaning that it runs in a terminal. It lets users interact with a collection of documents through natural language. Its teaching purpose is to demonstrate how clients and servers built on the open standard MCP work together: the MCP client communicates with Claude and the user, while the MCP server supplies tools for the documents. Building it gives hands-on experience with both sides of the MCP architecture.